# Three ways to see whether a self-hosted Agent Proxy works

Claude Code's self-hosted Agent Proxy offers three health checks: a readiness endpoint, a diagnostic command called `doctor`, and the traffic lines in its log. All three are run on the proxy's machine as the proxy's account, and each answers a different question.

**Readiness** shows whether Anthropic has accepted a heartbeat from the proxy.

```bash
curl http://127.0.0.1:8081/readyz
```

The endpoint answers 200 once a heartbeat has been accepted. The answer lags behind failures: after heartbeats start to fail, `/readyz` can go on returning 200 for up to 90 seconds.

**The `doctor` command** is `claude self-hosted-agent-proxy doctor`. Run it as the proxy's account, calling that account's `claude` by its full path. Started from your own login, it reports failures that are expected there. On a VM where the unit, the proxy's systemd service file, sets `SELF_HOSTED_AGENT_PROXY_KEY_FILE`, give the same path to `--key-file`:

```bash
sudo -u agent-proxy -H /var/lib/agent-proxy/.local/bin/claude self-hosted-agent-proxy doctor --key-file /etc/agent-proxy/agent-proxy-key
```

**Traffic** shows whether requests are passing through. The proxy logs JSON lines to standard error, or to the file named in `SELF_HOSTED_AGENT_PROXY_LOG_FILE`. Each request that the proxy reads and finishes forwarding produces an `agent_proxy_forward_complete` line. Two kinds of traffic are exceptions: GitHub traffic that the proxy relays, and WebSocket connections to the Anthropic API. A missing line for one of those isn't a sign of failure.